**Where do I find Cowork usage numbers?**

Claude Cowork usage data comes through two channels. One is the admin dashboard in claude.ai, the organization analytics view. The other is the Analytics API, which gives programmatic access and is available on the Enterprise plan only. Together they show how your organization is adopting and using Cowork, from high-level active user trends down to which skills and connectors see the most use. If your members have the unified Claude experience, which brings Chat and Cowork together, both channels report their usage under "Chat and Cowork unified" rather than under Chat or Cowork.